**We have a Claude Tag bundle rule that blocks requests when a header has a certain value. Is it fine to redact that header in the self-hosted Agent Proxy?**

Don't redact it. Anthropic's check, the check the proxy sends for a request, sees `redacted-by-agent-proxy` in place of every redacted value. A rule that blocks by comparing that value therefore stops matching, and the requests it used to block are no longer blocked. This holds for headers and query parameters alike. Go through the rules in your Claude Tag bundles before redacting, and leave out of `SELF_HOSTED_AGENT_PROXY_REDACT_HEADERS` and `SELF_HOSTED_AGENT_PROXY_REDACT_QUERY_KEYS` any value they compare.